**On our Docker Compose host for a Claude Enterprise MCP tunnel, would `sudo rm -r data` do for the credential cleanup?**

Give the full path instead. A Docker Compose install's credentials are deleted by removing its `data/` directory, and spelling out the whole path protects other directories with that name:

```bash
sudo rm -r /path/to/mcp-tunnel/data
```

Replace `/path/to/mcp-tunnel` with the install's own directory. This is the last step of removing the tunnel, after the connectors are removed, the stack is stopped and the tunnel is archived. Repeat it on every install, so that a new install doesn't use the certificate authority (CA) again, and delete any backup of these credentials when no install uses the CA.